**Q: Is it safe to send `user.interrupt` to a Claude Managed Agents thread that's already stopped, or will it throw?**

That depends on how it stopped. Claude Managed Agents (beta) treats these cases differently:

- A child thread (any thread other than the primary) that is idle with `end_turn` or `budget_reached`: the interrupt is a no-op.
- A terminated thread: an interrupt that names it in `session_thread_id` returns a 400 error.

So code that sends `user.interrupt` to each thread in turn is harmless for children idle with those two stop reasons, but it should skip terminated threads or handle the 400 response.